**Looking for the toggle to enable customer-managed keys for Claude**

*I've clicked through every settings page I can find and can't see how to turn this on for our organization. Am I missing a switch? And is this something every org has to do eventually?*

The starting point is a conversation with Anthropic. Customer-managed encryption keys (CMEK), where Anthropic encrypts certain data at rest with a key held in your own cloud, get turned on when an eligible organization contacts its Anthropic account team. Eligibility is a condition, so confirm it with that team before you plan the work.

As for your second question, no. CMEK is optional on Claude products. If you do go ahead, the person performing setup needs a particular role, such as Organization Admin on Claude Platform.